**Q: People keep saying "agent" in Claude API discussions and I nod along, but honestly, what is it? Is it just a long chain of prompts that I write out?**

No, a chain of calls that you lay out in advance is a workflow. In an agent, you give Claude a set of basic tools, and Claude is expected to formulate its own plan for using them to complete the task.

The difference comes from what you know at development time. With an agent, you don't know exactly what tasks will be provided, so the system has to be more adaptive than a workflow. Claude works out how to handle each challenge, sometimes by combining tools in unexpected ways. That adaptability comes with less predictable behavior.